The ranking floor is the bar that a cost lever must clear in the Claude API cost-optimization workflow, `/claude-api cost-optimize`. If nothing clears it, the changes deliverable reads "no changes recommended". The workflow counts that as a successful outcome and states it plainly, without manufacturing a lever to fill the report. The same phrase can close the report as its next step.